When Claude runs commands and works on files in its sandbox during a Claude API request, the container's data may remain stored for as long as 30 days. A developer checking which Claude Platform features qualify for zero data retention, abbreviated ZDR, will find that this one does not. The feature in question is the code execution tool, whose ZDR status is not eligible.